**Which practice areas have intake template files in the legal-clinic plugin?**

The README in the intake-templates directory of Claude for Law School Clinics, the legal-clinic plugin in Anthropic's claude-for-legal repository, lists four files for the `/client-intake` skill:

- `immigration.md`
- `housing.md`
- `family.md`
- `consumer.md`

An intake template holds the questions to ask a client in a given practice area, and the arrangement is one file per practice area the clinic handles. The plugin's main README also names criminal defense and civil rights among the fields where law school clinics work, but the intake-templates README lists only the four files above.